# Code review: an MCP setup script for Claude Code

A teammate submitted this script, which registers two Model Context Protocol (MCP) servers in Claude Code before an unattended `claude -p` run on the same machine:

```bash
claude mcp add --transport stdio db -- npx -y @bytebase/dbhub \
  --dsn "postgresql://admin:pass@prod.db.com:5432/analytics"
claude mcp add --transport http sentry https://mcp.sentry.dev/mcp
```

**Comment 1: the database account.** DBHub (`@bytebase/dbhub`) connects Claude to a relational database through the `--dsn` connection string. The `admin` account here can write. Switch to a read-only user so that the queries Claude runs can't modify data.

**Comment 2: running the script twice.** Adding a server name that already exists at the same scope fails. On a machine where `sentry` is already registered, the second command stops with `MCP server sentry already exists in local config`. Skip that line where the server is present.

**Comment 3: nobody signs in.** Sentry's server uses OAuth, and the script only registers it. For a `claude -p` run, as for an Agent SDK run, sign-in has to happen on the same machine before the run starts. The command `claude mcp login <name>` runs a configured server's OAuth flow straight from the shell, with no need to open the `/mcp` panel in a session. Its counterpart, `claude mcp logout <name>`, clears the stored credentials later.

The revised one-time setup:

```bash
claude mcp add --transport stdio db -- npx -y @bytebase/dbhub \
  --dsn "postgresql://readonly:pass@prod.db.com:5432/analytics"
claude mcp add --transport http sentry https://mcp.sentry.dev/mcp
claude mcp login sentry
```